Nomvula writes the internal handbook for a data team, and she documents each add-on the team uses with Claude. For every part of an add-on she notes when it runs. She wants to know whether the team's AWS database helper has any piece that is tied to a particular moment in the work.

It has one. The Databases on AWS plugin in the Claude marketplace includes a component called PostToolUse, and the listing's description of it is "Runs after a tool call". The timing is what the entry states: first a tool is called, then PostToolUse runs. The other included components are described differently. Aurora Dsql and Cloudwatch run on the user's computer, Awsknowledge connects to `knowledge-mcp.global.api.aws`, and dsql is for building with Aurora DSQL. In her handbook, Nomvula can list PostToolUse as the Databases on AWS component that runs after a tool call.